A studio that produces audio dramas generates whole-season scripts of about 250k tokens in one go. Its pipeline sends jobs to Claude Sonnet 5.5 through the Message Batches API with this beta header:

```text
output-300k-2026-03-24
```

The developer plans to change the model to Claude Sonnet 5.6 and leave the rest alone.

The header, which allows up to 300k output tokens on the Message Batches API, is not listed for Claude Sonnet 5.6. The models listed for it are Claude Opus 5.5, Opus 5, Opus 4.8, Opus 4.7, Opus 4.6, Claude Sonnet 5.5, Sonnet 5, Sonnet 4.6, and Claude Haiku 5.5. The stated max output of Claude Sonnet 5.6 is 128K tokens, which is the limit on the synchronous Messages API.

The studio can keep season-length jobs on a listed model, or plan scripts in parts that fit within 128K tokens on Sonnet 5.6.